**Q: Old tool outputs are bloating my context. Can I just truncate them after a few turns?**

Client-side truncation after the fact is an edit on Claude models with preserved thinking. The Claude API checks each thinking block against the conversation as you sent it, so shortening an old result invalidates the thinking that follows.

Do the sizing at ingestion. Before the first request that carries a tool result, document or image, truncate the output, downscale the image and count the tokens. After that first send, never modify it.

When you need room later, let the server do the trimming. Server-side context editing offers tool-result clearing and thinking clearing, and server-side compaction is also available. Neither counts as an edit for the preserved-thinking check.